**Using Notion from Claude Code without a slash command**

Documenting code changes in a team's knowledge base, setting up task tracking, creating documentation, and searching Notion can each begin by asking Claude directly. This route sits beside slash commands like `/notion-create-page` as a second way of working. Both ways are offered by the Notion plugin for Claude Code, listed in the Claude marketplace.